**Block order in two kinds of Claude stream**

A streamed response from the Claude Messages API is a series of content blocks, each identified by an `index`. Code that assumes a fixed block type at index 0 breaks, and two example streams show why.

| | Tool example (`claude-opus-5`) | Thinking example (`claude-opus-5-6`) |
|---|---|---|
| Index 0 | `text` | `thinking` |
| Index 1 | `tool_use` | `text` |
| Final `stop_reason` | `tool_use` | `end_turn` |

In the tool example, which defines a `get_weather` tool, text leads. The block at index 0 streams `text_delta` events and closes with `content_block_stop`, and only then does the `tool_use` block open at index 1. A tool-use response can therefore contain prose ahead of the call.

In the thinking example, which requests adaptive thinking with a summarized display, text comes second. The first block opens as `{"type": "thinking", "thinking": "", "signature": ""}`. It fills through `thinking_delta` events, receives a `signature_delta` (the signature that the API uses to verify the block's integrity), and closes. The `text` block takes the next index.

That layout is not guaranteed on every request. Under adaptive thinking, Claude Opus 5.6 determines whether to think, so a response may have no thinking block. When one exists, it streams before the text.

Both streams report their outcome late. The opening `message_start` event has `stop_reason` set to `null`. The value appears in `message_delta`, ahead of `message_stop`: `"stop_reason":"tool_use"` with `"usage":{"output_tokens":89}` in the tool example, and `"stop_reason": "end_turn"` in the thinking example. A handler should read the type from each `content_block_start` event and run a tool only when the stop reason is `tool_use`.